**Telling memory tool writes from API writes on Amazon Bedrock**

A developer can tell how a memory version on Amazon Bedrock was written by looking at its recorded writer. A `session_actor` is what a write through a memory tool produces. A write through the API is attributed to the caller instead, "with the fields `created_by` has on a memory store," as the Claude API reference puts it. Both cases belong to one type in the beta Managed Agents API, `BetaManagedAgentsBedrockMemoryActor`.